Homeowners using a solar-savings calculator ask its chat how their bills might change, and the product manager wants a graph they can play with right inside the conversation. The site's chat is already built on CopilotKit.

The model to follow is the CopilotKit (AG-UI) quickstart for Claude Managed Agents (beta), at `managed-agents/copilot-kit-ag-ui` in the `anthropics/claude-quickstarts` GitHub repository. It is a personal finance assistant in a CopilotKit chat, and two of its parts carry over.

First, the AG-UI adapter for Claude Managed Agents maps every chat thread to a managed session, the running agent instance that keeps the transcript and runs tools in a sandbox. The adapter streams replies token by token. Second, custom tools render interactive charts inline in the conversation, which is the technique the savings graph needs.